**Code review: a web tool configuration for Claude Managed Agents**

A pull request proposes this `tools` entry for a research agent:

```json
{
  "type": "agent_toolset_20260401",
  "configs": [
    {
      "type": "web_search",
      "name": "web_search",
      "enabled": true,
      "allowed_domains": ["192.0.2.10", "arxiv.org"],
      "blocked_domains": ["ads.example.com"],
      "user_location": { "type": "approximate" }
    },
    {
      "type": "web_fetch",
      "name": "web_fetch",
      "enabled": true,
      "max_content_tokens": 0
    }
  ]
}
```

**Both lists on one entry.** `allowed_domains` and `blocked_domains` are mutually exclusive on the same entry. The allow list already names the only reachable hosts, so remove the block list from `web_search`.

**An IP address in the list.** IP addresses break the domain list rules. Violations return a 400 `invalid_request_error` when an agent is created or updated, and when a session create or update supplies `tools`. The message identifies the list and the zero-based position, so the first item here corresponds to `allowed_domains.0: IP addresses are not supported...`. Replace it with a hostname such as `docs.example.com`.

**An empty location.** `user_location` needs at least one of `city`, `region`, `country` or `timezone` beside `"type": "approximate"`. A valid form is `{ "type": "approximate", "country": "US", "timezone": "America/Los_Angeles" }`, with an uppercase two-letter ISO 3166-1 country and an IANA timezone.

**A zero cap.** `max_content_tokens` must be a positive integer, for example `50000`. It limits fetched text only, so PDFs and other binary content pass uncapped.

**No filter on fetch.** The search list does not carry over, because each tool holds its own. Give `web_fetch` its own `allowed_domains` if it should stay on the same sites.